`OTEL_METRICS_INCLUDE_SESSION_ID` and `OTEL_METRICS_INCLUDE_ACCOUNT_UUID` are cardinality controls for Claude Code's OpenTelemetry export, meaning they decide which attributes metrics and events carry. The first includes `session.id` and, for cloud sessions, `ccr.session.id`. The second includes `user.account_uuid` and `user.account_id`. Each defaults to `true`, and setting one to `false` removes its attributes.

```bash
export OTEL_METRICS_INCLUDE_SESSION_ID=false
export OTEL_METRICS_INCLUDE_ACCOUNT_UUID=false
```